**We mirror our Claude Enterprise plugins in a database and drop rows when the Activity Feed says a plugin was deleted. Why do stale rows pile up?**

Some removals never produce a per-plugin event on the Compliance API Activity Feed. That is the case when a Git synchronization removes a plugin, when its marketplace is deleted (you get a single `marketplace_deleted` event), and when a member's account or the organization is deleted.

The Plugins API does not report deletions either. A deleted plugin just stops appearing in the next list. Re-list the full inventory periodically and drop rows that no longer appear:

```
GET /v1/organizations/plugins
```

Page until `next_page` is `null` before comparing, because a short or empty page is not always the last.